**Skill `name` collisions at session creation**

The `name` of a skill is compared across an agent and its subagents when a session is created on self-hosted Claude Managed Agents 0.20.0. If two different skills in that group share a `name`, the session can't be created. Release 0.20.0 began enforcing this, so a configuration that worked on 0.18.0 can fail. Renaming one skill or removing one clears the conflict.